**In what order should we tackle a move from our direct Anthropic API organization to Claude Platform on AWS?**

Treat it as a cutover to a new organization, in four stages:

1. Create the new organization by signing up in the AWS Console.
2. Recreate access and configuration there, since API keys, workspaces and Claude Console settings don't carry over.
3. Update your integration: the base URL, the authentication method and the `anthropic-workspace-id` header on inference and resource requests.
4. Shift traffic at whatever pace suits you, because both organizations can serve requests in parallel.

If a private offer is involved, finish the sign-up in stage 1 before the offer is accepted. This path doesn't describe Claude Enterprise (claude.ai) organizations, whose account and migration behavior is different.